# Worked example: one service account, three workspaces

An administrator wants to take a service account out of three workspaces. The tool is the Claude API's Remove Workspace From Service Account endpoint, which removes a service account from one workspace per call and needs an OAuth access token with the `org:admin` scope:

```
DELETE /v1/organizations/service_accounts/{service_account_id}/workspaces/{workspace_id}
```

**First call: an active workspace that is not the default.** The API returns 200, and the service account is removed from that workspace.

**Second call: an archived workspace.** The API returns 400, which is the endpoint's response for archived workspaces.

**Third call: the default workspace, where the service account has an explicit membership row.** The row is deleted, but the service account does not leave the workspace. It falls back to the implicit `workspace_user` membership. Should the administrator send the same DELETE again, it would now hit that implicit membership, return 200 as a no-op, and leave the membership standing.

The tally is one removal, one rejected request, and one membership reverted from explicit to implicit.

Any of the calls could also have failed in other ways. A 403 response may carry the code `sandbox_egress_restricted`, which appears as the value of `error.details.error_code` in the response body. The general HTTP errors of the Claude API are possible here as well, as they are for any method.